**Keeping parallel subagent edits from colliding**

When several Claude Code subagents edit files at once, giving each its own git worktree (a separate checkout on its own branch) prevents their changes from conflicting. One way to request this is to tell Claude "use worktrees for your agents". The other is to declare it in a custom subagent's definition under `.claude/agents/`, by adding `isolation: worktree` to the frontmatter:

```markdown
---
name: refactorer
description: Applies mechanical refactors across many files
isolation: worktree
---
```